Four jobs are divided among four skills in a Claude plugin for Automation Anywhere. Connecting to a Control Room tenant belongs to `onboarding`, creating solutions to `build`, documenting an existing Process to `explain`, and handling lessons from real work to `improve`. Together these make up the set of skills shown in the marketplace listing for Automation Anywhere Code.